**A one-channel trial that would reach everyone**

The head of customer support at a bike retailer wants to try having Claude read the shared support mailbox in a single channel. His plan is to connect it now and sort out the other channels next week.

Claude Tag works in the opposite order. The first credential added for a service from the **Claude's connectors** tab is on in every workspace and channel as soon as it is saved. His Gmail connector would be available across the organization immediately.

An admin who wants narrower reach should look into where a new connector applies before the credential is saved. With Google sign-in, that means before clicking **Sign in with Gmail** (or the Drive or Calendar button). With a service account added through **Custom connector**, it means before clicking **Connect**.